**Q: Describing "the little button under the second dropdown" to Claude in Chrome is painful. Can I just show it? Also, can it attach my receipt photo to a form?**

Both are possible. To share visual context with Claude in Chrome, upload an image or capture a screenshot of a specific region of the screen. That points Claude to the exact button, field, or detail, and it is much quicker than putting a complex layout into words.

For the receipt, give Claude the image and say where it should be uploaded. This works for things like an expense report, a form attachment, or a picture upload.